**Who and when in a redacted memory version on the Claude API**

Actors and times take two different shapes in a memory version, the record of a single change to a memory in a Claude API memory store. In the sample response of the beta Redact a Memory Version endpoint, an actor is an object:

```json
{"session_id": "x", "type": "session_actor"}
```

That form fills both `created_by` and `redacted_by`. A time is written as a string such as `"2019-12-27T18:11:19.117Z"`, the format found in `created_at` and `redacted_at`.